**A submodule commit keeps bringing the same reminder**

Priya maintains a firmware repository whose shared drivers live in a Git submodule. Her `.gitmodules` sets `ignore = all` for it, yet after Claude commits a driver fix inside the submodule, the session tells Claude to commit and push.

Her company runs Claude Code cloud sessions in a self-hosted environment (public beta on Team and Enterprise plans), meaning on its own infrastructure. The reminder comes from `stop-hook-nudge.sh`, the reference Stop hook script that prompts Claude, at most once per turn, to commit and push before the session ends. For submodules, it checks which commit each one is on, not the files inside it. A new submodule commit therefore prompts Claude until the parent repository records it, and `ignore = all` doesn't change that. The fix is to have Claude commit the submodule's new position in the parent repository and push.